The complete Model Context Protocol (MCP) tool-use flow with Claude runs in this order:

1. The user's question reaches the application server.
2. The MCP client sends a ListToolsRequest and receives a ListToolsResult.
3. The application server sends the query plus tools to Claude.
4. Claude returns a tool use request.
5. The MCP client sends a CallToolRequest to the MCP server.
6. The MCP server calls the external service, such as GitHub.
7. A CallToolResult returns to the MCP client.
8. The application server sends the tool result to Claude.
9. Claude's final response goes to the user.